**Branch or SHA: which does a `github_repository` resource take in Claude Managed Agents, and what if I give neither?**

Either one, through the `checkout` field of the resource on the session request (Managed Agents beta). A branch is written `{type: "branch", name: "main"}` and a commit is written `{type: "commit", sha: "..."}`. With no `checkout` at all, the session uses the repository's default branch. Here is a resource that selects a branch:

```json
"resources": [
  {
    "type": "github_repository",
    "url": "https://github.com/owner/repo",
    "authorization_token": "ghp_...",
    "checkout": { "type": "branch", "name": "main" }
  }
]
```

The `url` and `authorization_token` fields are required whichever way you handle `checkout`.